# Worked example: following a background test run through `claude mcp serve`

An MCP client connected to `claude mcp serve`, the command that runs Claude Code as an MCP server, wants to start a test suite without waiting for it. It calls the Bash tool with these arguments:

```json
{
  "command": "npm test; echo DONE",
  "run_in_background": true
}
```

The JSON text of the result includes `backgroundOutputPath`, which holds the path of the command's output file. Its presence means the command was left running. The field appears in Bash and PowerShell results and requires Claude Code v2.1.295 or later. A foreground command that moves to the background on reaching its timeout produces the field too.

The `echo DONE` suffix exists because Claude Code writes no closing line to the file and sends the client no notification. Once `DONE` shows up in the file, the command has finished.

To see the output so far, the client can open the file directly or pass the path as `file_path` to the server's `Read` tool. With only `file_path`, `Read` returns the first page, or fails if the file exceeds the size limit, so a long log needs two calls with `offset` and `limit`, which work at any file size.

1. Call `Read` on the path with `offset` `1` and `limit` `1`. Suppose the result reports `totalLines` as 4812.
2. Subtract nine, which gives 4803, and call `Read` with `offset` `4803` and `limit` `10`.

The second call returns the last ten lines. If `DONE` is among them, the tests have ended. Otherwise the client repeats both calls later.